# Incident review: batch responses filed under the wrong products

**Setting.** A catalog job written with the Claude PHP SDK sent one request per product through the Message Batches API, which processes a group of Claude API message requests submitted together.

**Symptom.** Responses were stored against products that they did not describe.

**Cause.** The job counted entries as they came out of `resultsStream()` and paired the third result with the third product, the fourth with the fourth, and so on. Batch results arrive in any order, so position says nothing about which request produced an entry.

**What the job already had.** Each request entry was correctly formed, with a `customID` key and a `params` key carrying camelCase message parameters. Here `$sku` is the product code and `$messages` is its prompt:

```php
$requests[] = [
    'customID' => $sku,
    'params' => ['model' => 'claude-opus-5-6', 'maxTokens' => 1024, 'messages' => $messages],
];
```

**Fix.** The label comes back on every result as the property `customID`, so the job now keys on `$entry->customID`. It also branches on `$entry->result->type`, which is `'succeeded'`, `'errored'`, `'canceled'` or `'expired'`. The response is read from `$entry->result->message` for `'succeeded'` entries, and the other outcomes are recorded separately.

```php
$responses = [];
$unfinished = [];

foreach ($client->messages->batches->resultsStream($batch->id) as $entry) {
    if ($entry->result->type === 'succeeded') {
        $responses[$entry->customID] = $entry->result->message;
        echo $entry->customID, ': ', $entry->result->message->stopReason, "\n";
    } else {
        $unfinished[$entry->customID] = $entry->result->type;
    }
}
```

**Result.** `$responses` maps each product code to its own message regardless of arrival order, and `$unfinished` lists the product codes whose requests errored, were canceled or expired.